# How to rotate a bearer secret with the Claude Tag API

A Claude Tag bundle holds what Claude needs in a Slack channel, including credentials, which let Claude call a service without seeing the secret. The Claude Tag API, which is in beta and available to organizations on a Claude Enterprise plan, can replace such a secret from a secrets manager or a script. These steps use curl.

**1. Read the credential.** Someone might have changed its hosts or settings, so check them before you send a new secret. `GET /bundles/{bundle_id}/credentials/{id}` returns the credential without its secret.

**2. Send the new `auth` object.** Post it to the same URL. The path starts with `https://api.anthropic.com/v1/organizations/claude_tag`, as every Claude Tag API path does. The request carries `x-api-key`, `anthropic-version` and `anthropic-beta`, plus `content-type` because it has a body:

```bash
curl -X POST \
  "https://api.anthropic.com/v1/organizations/claude_tag/bundles/$BUNDLE_ID/credentials/$CREDENTIAL_ID" \
  -H "content-type: application/json" \
  -H "x-api-key: $ANTHROPIC_API_KEY" \
  -H "anthropic-version: 2026-10-21" \
  -H "anthropic-beta: experimental-claude-tag-2026-10-21" \
  -d @- <<EOF
{
  "auth": {
    "type": "bearer",
    "headers": [
      {"name": "Authorization", "value": "Bearer $NEW_BILLING_API_KEY"}
    ]
  }
}
EOF
```

For a `bearer` credential, the new `headers` list replaces the old one, so include every header that the credential needs, even those that haven't changed.

**3. Revoke the old secret later.** Claude picks up the new secret within about a minute. Leave the old one valid for a few minutes, and then revoke it at the service.

The read in step 1 needs a key with the `read:claude_tag` scope, and the update in step 2 needs `write:claude_tag`. Some credential types, such as OAuth sign-ins, are read-only in the API and are changed in claude.ai.